`aws bedrock get-account-data-retention --region us-east-1` reports which data retention mode an AWS account currently has on Amazon Bedrock's `bedrock-runtime` endpoint:

```bash
aws bedrock get-account-data-retention --region us-east-1
```

A company setting up zero data retention (ZDR) for its customers' Claude requests runs this AWS CLI command before it changes the mode to `none`, and it keeps a note of the result. That note is what lets the company set the earlier mode again if a model fails its test afterward. The retention step is done in each AWS region that the company uses.